Defamation (libel / slander) carries four baseline elements in the element templates of the claim-chart skill in Anthropic's litigation-legal plugin, which cite Restatement (Second) of Torts § 558 and the CACI 1700 series of California pattern jury instructions. They are a false statement of fact (not opinion), publication to a third party, fault, and damages, with per se categories possibly obviating special damages. Fault means negligence for a private plaintiff on a matter of public concern, or actual malice for a public figure or public official under *New York Times Co. v. Sullivan*, 376 U.S. 254 (1964). The jurisdiction's own law controls.